To stop a Claude Tag bundle from giving Claude write access to a GitHub repository it already contains, an Owner or Claude Tag admin opens the **⋮** menu on that repository's row and selects **Read-only**. The level can also be set at the moment of adding: after **Add** under **What's in it** and **Repository**, the menu next to the selected repository offers **Read-only**, and clicking **Add** completes it. Another grant with write access would still keep the repository writable in a channel.